`sign-in-with-claude.html` and `link-your-claude-organization.html` are Anthropic's two Claude button samples for Claude Platform OAuth (beta, subject to change). The first is for signing in with Claude and the second is for Linked billing. Each builds its button from a link element of this shape:

```html
<a class="claude-button" href="...">
```

Neither sample is complete as HTML alone, since both also need the Claude button CSS.